Why a streamed Claude Messages API text response ended cannot be read at the start of the stream. The opening event, `message_start`, shows `"content": []`, `"stop_reason": null` and a first `usage` object listing `input_tokens` and `output_tokens`. A value such as `end_turn` appears only after the content blocks, in a payload like `{"type": "message_delta", "delta": {"stop_reason": "end_turn", "stop_sequence": null}, "usage": {"output_tokens": 15}}`. The event to read for the stop reason is `message_delta`.